**Argo CD, `kubectl apply` and Kustomize installs**

Argo CD and `kubectl apply` (Kustomize counts as part of the latter) are deployment methods for a Claude Enterprise MCP tunnel that fall back on the Helm check instructions wherever they have no instructions of their own. Those Helm commands assume two defaults, a `values.yaml` file and the name `mcp-tunnel`, unless a step states otherwise. An install with a different name swaps it in for `mcp-tunnel`. For research preview tunnels, the check instructions apply only on release 3.0.0 or later.